**CLAUDE.md and CLAUDE.local.md in the same folder: which gets read first in Claude Code?**

`CLAUDE.md` comes first. In each directory, Claude Code appends `CLAUDE.local.md` after `CLAUDE.md`, so your personal notes are the final thing Claude reads at that level of the tree. `CLAUDE.local.md` is the file for private per-project preferences, which you add to `.gitignore` so it isn't committed.

The ordering applies directory by directory. With both files present in a parent folder and in your working directory, the parent's `CLAUDE.md` and `CLAUDE.local.md` come first as a pair, followed by the working directory's pair. The local file is added alongside the shared one and doesn't replace it.